A product manager wants a copy of one particular revision of something her team built in a Claude conversation, not merely a description of it. The backend developer she asks needs to know how to check that revision and then fetch it.

Anthropic's Compliance API serves artifacts by version, with two calls:

```
GET /v1/compliance/apps/artifacts/{artifact_version_id}
GET /v1/compliance/apps/artifacts/{artifact_version_id}/content
```

The first returns metadata for an artifact version, without the content body. The second downloads the content of that artifact version for compliance purposes. In both paths the placeholder is `{artifact_version_id}`, so each request refers to one specific version. The developer reads the metadata to confirm that he has the revision she means, then adds `/content` to the same path to get the body.